A public library uses Claude twice through the Messages API: one job sorts donated books into genres, and a chat window answers patrons' questions about renewals. Neither has used model reasoning so far, and the developer assumes both can switch to Claude Sonnet 5.6 the same afternoon.

The token adjustment is the same, but the advice differs. Thinking is always on in Claude Sonnet 5.6, takes time and uses output tokens.

The genre sorter is a classifier. Classifiers that ran without thinking are recommended to move to Claude Sonnet 5.6, with `max_tokens` raised by about 1,024 at `low` effort, set through `output_config.effort`.

The renewals window is a chat and support workload. It needs the same increase of about 1,024 at `low` effort, but it should be tested first, because replies from Claude Sonnet 5.6 can start later. The sorter can move now, and the chat waits on a trial run.